**`test_integration.py` in the Browser Use Demo**

`test_integration.py` holds the end-to-end integration tests of the Browser Use Demo, the Playwright browser automation example for Claude in Anthropic's claude-quickstarts repository. It covers the complete message rendering pipeline, state initialization and persistence, event loop management with async operations, and error propagation across components. The file also tests the full user interaction workflow, performance with large datasets of 1000+ messages, and deeply nested content structures.